**Q: How do I know when I'm done testing Claude model and effort combinations for cost? Do I have to fill the whole grid?**

You don't. The eval-driven walk keeps an incumbent, the current passing cell, with cost c*. Stop once both conditions are true:

- No cell you have yet to probe has a projected cost under c*.
- The extension trigger is quiet. That trigger calls for probing the low-effort cell of the frontier tier above the grid, and it fires when the top row's low-effort cell failed and that row's passing cells price near the frontier tier.

At that point the incumbent is the walk's answer, even though some cells were never run.